**Common use cases for Claude Skills**

The Claude Skills Cookbook (skills/README.md in anthropics/claude-cookbooks) sorts common uses of Skills, Claude's loadable packages of instructions, code and resources, into three groups. Financial reporting covers automated quarterly reports, budget variance analysis and investment performance dashboards. Data analysis covers Excel-based analytics with complex formulas, pivot table generation, and statistical analysis and visualization. Document automation covers branded presentation generation, report compilation from multiple sources and cross-format document conversion.